**Hand-stopping a sandbox: the two triggers**

A by-hand sandbox stop is the fallback on self-hosted Claude Managed Agents for cases where a pause doesn't stop the sandbox. It has two triggers:

1. You suspect that the sandbox is compromised.
2. The session still shows `pausing` after a minute.

Either trigger is enough. The fallback exists because compromised code can freeze its worker and go on running with the network access that the sandbox has.